**A Claude Code plugin in our catalog runs a command to get a download token. I assume I'm shown that command and asked before it executes?**

That's right. The mechanism is `headersHelper`, added for plugin marketplaces in Claude Code 2.1.238. Set on a url marketplace or on a catalog entry, it runs a command that mints HTTP headers, such as a short-lived token, for catalog fetches and same-origin archive fetches.

A catalog entry's `headersHelper` runs only when you install or update that plugin, and only after its command has been shown. The `claude plugin install` and `claude plugin update` commands ask `[y/N]` at that point, unless you pass `-y`.